**Partial update for a `multiagent_20261001` block?**

*Managed Agents. Retrieved my agent, and its `multiagent` block has type `multiagent_20261001`. New advisor model needed. Full block or partial?*

Partial. For that block type, Claude Managed Agents (beta) needs just two things from the block in your update: its `type` and its `advisor` setting, which carries the advisor's new model. The advisor is the second model that the agent consults. Whatever else the block holds stays on the agent as it was, so you don't need to copy it into the request.

This rule depends on the type, so read it from the retrieved agent each time. A block of type `coordinator` behaves differently: you send all of it, because omitted settings take their defaults. In C# and Go, the fields are spelled `Multiagent` and `Advisor`.